**Who can change what in Claude Tag**

Control over Claude Tag in a channel is split among several roles. Most of it centers on the channel's settings page, which holds the channel instructions (the rules a person writes for the channel), the Respond automatically setting, and the list of connections.

| Item | Who can change it |
|---|---|
| Channel instructions | By default, anyone in the channel who is a member of the Claude organization |
| Respond automatically | The same people, by default |
| Making the page read-only for members | An admin |
| Adding connections | Admins and channel managers only |
| Viewing, editing, and deleting memory notes in admin settings | Owners of the Claude organization |

Respond automatically determines whether Claude replies without being tagged. Member access to it, and to the instructions, is only the default, since an admin can make the page read-only for members.

Connections are stricter. They are listed on the settings page, yet adding one is reserved for admins and channel managers. This becomes relevant when Claude's replies feel thin or generic, because the likely cause is missing access to the tools the work lives in. The remedy is to ask whoever manages Claude Tag for the channel to connect those tools. Where the organization has it available, a user's own connectors can cover that user's requests.

Memory notes are the notes Claude keeps for use in later threads. Owners can manage both a channel's notes and the workspace-wide notes in Claude Tag's admin settings on claude.ai.

For anything locked that you need, the person to ask is whoever manages Claude Tag for your channel.